**404 on `/v1/organizations/connector_requests/{directory_connector_id}/approve`. Path looks right. Why?**

Check for the beta header first. Approve Connector Request is part of the beta Connectors API in the Claude Admin API, and every request to it must include `anthropic-beta: ce-connectors-2026-09-16`. Without that header the response is `404`, exactly as if the endpoint did not exist, so a missing header looks the same as a mistyped URL.

```http
POST /v1/organizations/connector_requests/{directory_connector_id}/approve
anthropic-beta: ce-connectors-2026-09-16
```

Also confirm that your organization is eligible. The Connectors API serves Claude Enterprise organizations only, and it is not available to Claude Platform (Claude Console) organizations or to those with HIPAA readiness enabled.